**Q: I already have a batch of tags on my Etsy listing and can't tell which ones are pulling their weight. If I paste them in, can the Keyword Research for Etsy plugin tell me which to get rid of?**

Yes, that is the job of the `compare-keywords` skill in the Keyword Research for Etsy plugin from the Claude marketplace. The skill takes a list of Etsy keywords or tags and compares them on two measures: estimated searches and competing listings. It then says which entries to keep, which to swap and which to drop. Its description names your situation as one of its intended uses, a seller pasting tags or keywords. It is also meant for a seller who asks which keyword or tag is better.